**Q: One of my MCP tool calls got moved to the background automatically. When it finishes, where do its files show up, and how do I connect them to the original call? TypeScript Agent SDK.**

Check the `task_notification` message. Claude Agent SDK for TypeScript 0.3.257 added an optional `resource_links` field to it for an auto-backgrounded MCP tool call that completed. The field lists the files that the call returned by reference. To associate the notification with the call that produced it, join the two on `tool_use_id`. The field is optional and was added for calls that completed, so your host should handle notifications that arrive without it.